A Windows endpoint engineer pushes a device management profile for Claude, opens the app's settings window, sees that everything is locked, and marks the ticket done. He may be closing it early.

With MDM delivery of settings for Claude Desktop on 3P, the desktop app running on a third-party cloud provider, confirming that the in-app configuration window opens read-only is a required check. On Windows it isn't proof that the values are right, because a misspelled value also locks the window.

The diagnostic report settles the question. He generates one with **Help > Troubleshooting > Generate Diagnostic Report**, opens `managed-config.txt`, and compares each value there with the value he set. Settings users shouldn't change need to be in place before the first user signs in.